**The customer answered "stay" or "move." What next?**

*New to this. After `user_profile_already_linked` told me the user profile was tied to another organization, I asked the customer which organization they want. What do I do with each answer?*

For Claude Platform OAuth linked billing (beta), when `error_description` starts `This user profile already has an active connection`, the two answers lead to different steps.

**They want to stay.** Keep the connection as it is. If you still need an approval, have someone with the Admin or Billing role in the linked Claude organization approve, and send the same profile.

**They want to move.** Follow the procedure for moving a customer to another organization. Unlinking stops billing this profile's customer, so go this way only once they've said they want it.